Two colleagues at a nonprofit want to try ready-made setups for Claude. Amara, a grants coordinator, prefers to stay inside the app, while Wen, the lone developer, wants to work where he usually finds code. Anthropic's open-source Cowork plugins, which are bundles of skills, connectors, slash commands, and sub-agents, can be reached in several ways. Amara can install them directly from Cowork, or browse the full collection on Anthropic's website first. If none fits grant work, she can upload her own plugin, which can be built using Plugin Create, the plugin that creates new plugins from scratch. Wen has another route, because the plugins are also available on GitHub for developers.